**Q: Federal answer vs. motion to dismiss: what windows does the legal-clinic plugin expect?**

They share one window. The federal plausibility bands in the legal-clinic plugin (Claude for Law School Clinics, in Anthropic's claude-for-legal repository) put a federal civil answer at about 21 days after service, or 60 / 90 days if service is waived. The row cites Federal Rule of Civil Procedure (FRCP) 12(a) and says to confirm by service method. A Rule 12 motion, such as a motion to dismiss, is filed in lieu of an answer under FRCP 12(b) and is listed as "Same as answer window."

These federal bands are always loaded alongside any state's bands. They are rough ranges for flagging a student's date for re-check, and they do not replace the student's own computation.